The Zoom Apps SDK skill in the partner-built Zoom plugin, a Claude plugin in Anthropic's knowledge-work-plugins GitHub repository, gives Claude an instruction for one particular question. If a user asks how to "show contents in Zoom App via Meeting SDK", Claude is told to first clarify which experience the user actually wants: one inside Zoom, or one embedded in their own product. The skill assigns the first to the Zoom Apps SDK and the second to the Meeting SDK.